**When the JSON tool refuses a response**

Felix, a data analyst at a publishing house, pipes an API response into his usual command-line JSON tool to pull out an ID. It stops with a complaint about characters that aren't allowed.

The tool is jq, and the error reads "control characters … not allowed". The launch-your-agent Claude Code skill explains that the Claude Managed Agents response embeds the agent's `system` prompt with literal newlines, which jq rejects.

The skill's fix is to parse with `python3` and `json.JSONDecoder(strict=False)` instead of jq. With the response saved to `/tmp/resp.json` through curl's `-o /tmp/resp.json`, this command prints the ID:

```bash
python3 -c "import json,sys; d=json.JSONDecoder(strict=False).decode(open('/tmp/resp.json').read()); print(d['id'])"
```

Session payloads carry the `system` prompt, so Felix should use the Python parser for them.